A developer with a long Claude API conversation may want to shrink the history while still giving Claude the latest exchanges verbatim. For example, in a data-model design chat, the early brainstorming can become a summary while the two newest questions and answers stay intact. On Claude Platform this is done by summarizing only the older turns through on-demand compaction and placing the recent turns, unaltered, behind the summary. The approach is called keep-tail compaction, and it is in beta.